**My coworker has never been asked to verify anything on Claude, but I got a prompt today. I figured that only happens if you broke a rule. Did I do something wrong?**

A verification prompt on Claude doesn't necessarily mean that. Anthropic is rolling out identity verification and business verification for a few use cases, and there are several ways to meet the prompt. It may come up when you access certain capabilities. It may be part of Anthropic's routine platform integrity checks. It may also be tied to other safety and compliance measures. Since the rollout is limited to a few use cases, and routine checks are among the triggers, the prompt alone isn't evidence of a violation.